**Q: We use prompt caching heavily. When a request in a Claude Message Batch is refused and I retry it on another model, I get a fallback credit token to cover the cache, don't I?**

Not for batches. A refusal inside a Message Batch, meaning a result of type `succeeded` with the stop reason `refusal`, comes with no fallback credit and no credit token. The consequence is that your retry on the second model pays to write any prompt cache again. So if the refused requests used caching, count that repeated cache write as part of the cost of resubmitting them, and don't write retry code that expects to find a token in the batch result.